**Where server-side fallback works, and what to use elsewhere**

Server-side fallback is a beta feature in which the Claude API retries a refused request on another model and hands back a single response. You turn it on with the `fallbacks` parameter and the beta header `server-side-fallback-2026-07-01`. It is in beta on the Claude API and on Claude Models on Google Cloud (Anthropic managed). Before designing around it, check how and where your requests are sent.

*Individual requests on a supported platform.* Set `fallbacks` and include the beta. The retry happens inside the API, so your application makes one call and reads one response.

*Batch requests.* Leave `fallbacks` out. Batches don't support the parameter, and a single request that sets it causes the entire batch to be rejected with a 400 `invalid_request_error`. Refusals in a batch are handled by a separate procedure for retrying refused batch requests.

*Microsoft Foundry.* Server-side fallback is not available on this platform. Choose client-side fallback or write your own retry logic. A request that carries `fallbacks` anyway gets a 400 `invalid_request_error` with this text:

```text
The `fallbacks` parameter is not supported for Azure AI Foundry requests.
```

"Azure AI Foundry" in that message is simply another name for Microsoft Foundry.

A team that sends interactive traffic to the Claude API, submits overnight batches, and also runs a deployment on Microsoft Foundry therefore needs three arrangements: `fallbacks` for the interactive calls, the refused-batch retry procedure for the batches, and client-side fallback or custom retries on Foundry.